Setting `tool_choice` to type `"tool"` with a tool's name forces that tool call in a Claude Messages API request. In a RAG (Retrieval-Augmented Generation) flow whose custom tool returns `search_result` blocks, this makes the retrieval step run every time. This Python SDK call uses claude-opus-5, where `client` is an `Anthropic()` client, `knowledge_base_tool` defines the tool named `search_knowledge_base`, and `messages` is the conversation:

```python
response = client.messages.create(
    model="claude-opus-5",
    max_tokens=1024,
    tools=[knowledge_base_tool],
    tool_choice={
        "type": "tool",
        "name": "search_knowledge_base",
        "disable_parallel_tool_use": True,
    },
    messages=messages,
)
```